**Before and after: time savings Anthropic reports from its internal use of Claude**

Anthropic's Enterprise AI Transformation Guide compares how long tasks took at Anthropic before and after its teams adopted Claude. All figures below are Anthropic's own reports about its own staff.

| Team | Task | Before | With Claude |
|---|---|---|---|
| Revenue Operations (RevOps) | Work done with Claude Code | Typically months | Days |
| Sales | Executive briefing documents | Six hours | One hour |
| Marketing | Drafting blog posts, social media campaigns, product announcements | Days of iteration | Hours |
| Finance | Executive summaries from complex datasets | Days of manual compilation | Automated by analysts using Claude |
| Human Resources | Employee questions | Tickets taking days to resolve | Answered in minutes |

Each row rests on a different tool or setup. In RevOps, one engineer used Claude Code to build an entire Salesforce application in under a week, including an org chart solution that would typically cost hundreds of thousands annually. Account executives work in Claude for Work daily, keeping project-based customer knowledge bases that hold all meeting notes, preparation documents and relevant research. Marketing built custom instructions encoding Anthropic's voice and style guidelines so that generated content aligns with brand standards. Finance built custom prompts that extract key metrics from quarterly results, flag anomalies requiring investigation and draft narrative explanations of variance analysis.

The Human Resources figure comes from Ask Claude, Anthropic's internal knowledge assistant. Anthropic adds that time to productivity for new hires improved significantly, and that employees can now become effective contributors within their first week.